A reduction of more than 70% in critical safety events, reached in the first three months, is the headline result of Anthropic's customer case study on Presien. The figure covers early deployments at worksites in Presien's field of construction and mining, and it refers to the company's Claude-powered platform for monitoring site data and surfacing risks, /loop.